**We're the ones selling the business this time. Is the corporate-legal plugin only built for acquirers?**

It handles both. The M&A module of Anthropic's Corporate Counsel Plugin (`corporate-legal`, in the claude-for-legal repository) supports buy-side work, where you act for the acquirer, and sell-side work, where you act for the seller. The practice profile, which is the plugin's configuration file at `~/.claude/plugins/config/claude-for-legal/corporate-legal/CLAUDE.md`, captures which side applies to the deal at hand, and the skills adjust their posture accordingly. The M&A module also has a per-deal setup command:

```
/corporate-legal:cold-start-interview --new-deal
```